**Reading records written to an earlier contract**

Records written under an earlier version of a handoff contract can still reach the skill that consumes them. The `quote-build` skill handles one by using whichever fields it recognizes and regarding everything else as absent, in line with the contracts README. In the supplier-bid contract of Anthropic's claude-for-manufacturing plugin, the condition that triggers this handling is an older value in `contract_version`.